When an application should reach only the resources of one Claude Platform workspace, give it a Developer API key scoped to that workspace, which confines its access there. When an application needs to pick the workspace request by request, it names its choice in a workspace ID header on each Claude API call. That second pattern uses a Developer API key scoped to the organization.